A craft brewery's fermentation advisor reaches Claude through the cloud account that the company already had, which is neither the Claude API nor Claude Models on Google Cloud (Anthropic managed). Its C# developer has begun sketching a loop that spots declined answers and resends them to another model.

The Anthropic C# SDK ships that piece as `BetaRefusalFallbackHandler`, in the namespace `Anthropic.Helpers`. Server-side refusal fallbacks are documented only for those two platforms, and the handler is the route everywhere else. It goes in the `Handlers` property of the platform's client, shown here on `AnthropicClient`:

```csharp
new AnthropicClient { Handlers = [new BetaRefusalFallbackHandler { Fallbacks = [new("claude-opus-4-8")] }] }
```

`Fallbacks` names the model that takes over after a refusal. One exception matters when choosing the main model: a `claude-sonnet-5-5` request that sends `between_tools` can't use the handler.